A developer who adds a tool to a Claude API request and makes a mistake in its schema sees the request rejected. One who switches models and leaves `max_tokens` at a number greater than the new model's limit sees a rejection too. Both are parameter validation failures, and the API answers each with HTTP 400, type `invalid_request_error`. Repeating the identical request will not clear either one.